**The `allowed_fallback_models` field and the beta it needs**

`allowed_fallback_models` holds a Claude model's permitted targets for server-side fallback, the beta feature that retries a refused request on a different model. You see it by retrieving the model with the `server-side-fallback` beta, for example `server-side-fallback-2026-07-01`:

```text
GET /v1/models/{model}
```

Replace `{model}` with the ID of the model that your requests ask for, such as `claude-fable-5-2`. Entries in the `fallbacks` request field have to name models from that list.